Priya leads a team that uses Claude Code in different places: two developers in the terminal, one in an IDE extension, one in the Desktop app, and several jobs in cloud sessions. She wants the same check to happen at the same moment every time, and reminding people to run it by hand has not worked.

Claude Code hooks fit this need. A hook is something she defines that executes automatically at a specific point in Claude Code's lifecycle. It can take one of five forms: a shell command, an HTTP endpoint, an MCP tool call, an LLM prompt, or a subagent. Priya picks the lifecycle event where the check belongs and the form that suits it, such as a shell command for an existing script. Hooks run in the terminal, IDE extensions, the Desktop app, and cloud sessions, which covers all four places her team works.